**Which models belong in the comparison run?**

A developer building a patent-drawing search assistant on Claude Managed Agents wants to compare models on one task: staying conversational while slow searches run. She needs the candidate list for her test harness.

That behavior is async tools, which is in beta on select models. The supported model IDs are:

- Opus: `claude-opus-5-6`, `claude-opus-5-5`, `claude-opus-5`, `claude-opus-4-8`
- Sonnet: `claude-sonnet-5-6`, `claude-sonnet-5-5`, `claude-sonnet-5`
- Haiku: `claude-haiku-5-5`
- Fable: `claude-fable-5-2`, `claude-fable-5-1`, `claude-fable-5`
- Mythos: `claude-mythos-5-2`, `claude-mythos-5-1`, `claude-mythos-5`

The platform affects the list. All fourteen are listed for the Claude API and for Claude Models on Google Cloud (Anthropic managed). Claude Platform on AWS lists eleven, without the three Claude Mythos models. Each test session is created with `async_tools` set to `{"type": "enabled"}` and the `managed-agents-2026-04-01` beta header.